**0.05, 0.80 and 0.15**

A Type I error rate (alpha) of 0.05, a power of 0.80 and an expected dropout rate of 0.15 are the values applied to a sample size calculation when the user leaves the optional settings alone. They hold whether the primary endpoint is continuous or binary. Claude asks whether the user would like to customize them, and No is the default reply. These defaults are defined in Step 4 of the clinical-trial-protocol skill, published in Anthropic's life-sciences repository.